**`organization_installation_preference_inherited`**

`organization_installation_preference_inherited` is a boolean-or-null field on the Plugins API's Plugin object. For an organization-owned Plugin it is true while the Plugin has no organization-wide installation setting of its own, so that `organization_installation_preference` shows its plugin marketplace's default. For a member-owned Plugin it is null. The Plugins API belongs to Claude Enterprise organizations only and is not offered to Claude Console organizations or to organizations with HIPAA readiness enabled.